**We want CI to validate our plugin marketplace on every commit. If we split traffic between the zip and repo validators, do we get double the rate limit?**

No, the two draw on the same allowance. Validate Plugin Marketplace Archive (`POST /v1/organizations/plugin_marketplaces/validate_archive`) is limited to 10 requests per minute per organization, and that limit is shared with Validate Plugin Marketplace Repository. Six archive checks and four repository checks in one minute use all of it.

A second limit applies too. Each validation request counts toward the 300 requests per minute that Plugins API `GET` requests share, even though the archive call is a `POST`. Both endpoints are part of the Plugins API, which is available only to Claude Enterprise organizations without HIPAA readiness enabled.